# Hypothetical post-incident review: sessions failed after an upgrade

**Scenario.** A team runs self-hosted Claude Managed Agents on Kubernetes with three customizations: an egress gateway, its own sandbox image, and the Files API for copying files in and out of sandboxes. During an upgrade it handled none of the three images that these customizations require.

**Finding 1: `cma-filesync` was missing.** With the Files API in use, sandbox pods cannot start unless that image exists. It has to be built from the new release's archive and pushed on each upgrade.

**Finding 2: the custom sandbox image was stale.** An outdated image can cause sessions to lack features or to fail at startup. The team's Dockerfile had not been compared with `kubernetes/sandbox/Dockerfile` in the new archive, which is the reference to check before rebuilding and pushing.

**Finding 3: the gateway image carried the previous tag.** The egress gateway's image must be built and pushed under the same tag as the other images of the new release.

**Contributing factor.** The team had treated these builds as one-time installation tasks. Each customization in fact adds a step to every upgrade.

**Actions.**

1. Put all three builds on the permanent upgrade checklist.
2. Make the Dockerfile comparison a prerequisite for the sandbox rebuild.
3. Schedule the builds for the period when the old release is still running. That is the default timing for the extra work that special setups need, unless a specific case states something different.
4. Keep any setting changes in the new release's files only, under the same default rule.